A lab's IT technician supports Linux workstations, MacBooks and a few Windows PCs, and one local tool server is installed at a different path on each. Claude Desktop on 3P covers this with a single `managedMcpServers` entry (an administrator-defined MCP server). Its `platformOverrides` object has three children: `win32` for Windows, `darwin` for macOS and `linux` for Linux. On the matching system, the settings there replace the entry's own, and anything left out keeps the entry's value.

```json
{
  "name": "lab-tools",
  "transport": "stdio",
  "command": "C:\\Tools\\lab-tools.exe",
  "platformOverrides": {
    "darwin": { "command": "/usr/local/bin/lab-tools" },
    "linux": { "command": "/opt/lab/lab-tools" }
  }
}
```

Lists and maps are replaced, not merged. A mistake under any operating system drops the server on all of them. Older versions ignore `platformOverrides`, so the Windows values stay in the entry itself until every device is updated.